**Q: Bash one-liner to grab only the YAML header of a Claude Code plugin settings file, without the dashes?**

A: The parsing reference in the plugin-dev toolkit's plugin-settings skill does it with `sed`. The header, called frontmatter, is the YAML between the `---` markers of a `.claude/plugin-name.local.md` file.

```bash
FILE=".claude/my-plugin.local.md"
FRONTMATTER=$(sed -n '/^---$/,/^---$/{ /^---$/d; p; }' "$FILE")
```

The command has three parts. `sed -n` suppresses automatic printing. The address `/^---$/,/^---$/` selects the range from the first `---` to the second. The block `{ /^---$/d; p; }` deletes the marker lines and prints everything else in that range, so `FRONTMATTER` holds the fields without the markers.